**Q: We run several thousand transactions a month. How does month-end-prep get all of them out of QuickBooks?**

It fetches them in pages. According to the QuickBooks reference of the month-end-prep skill in Anthropic's small-business plugin (anthropics/knowledge-work-plugins), the QuickBooks API returns a maximum of 1,000 rows per request, so a single call cannot cover a month of that size.

For businesses with high transaction volumes, the skill tells Claude to paginate, meaning to split the retrieval across several requests, using the `startPosition` and `maxResults` parameters. The batch size it specifies is 500 rows, chosen to stay safely under the 1,000-row limit. At that size, a month with 3,000 rows takes six batches.